Only one code path in a translation tool for trail-guide authors charges the customer's Claude organization. The rest, such as internal previews, the vendor pays for itself. A reviewer asks whether the whole codebase now has to opt in to something prerelease.

It doesn't. Linked billing is in beta on the Claude API, and its beta header is `user-profiles-billing-2026-10-01`. The header is required on a request that sends `billing_policy`. A request without `billing_policy` doesn't need it. The vendor therefore adds `user-profiles-billing-2026-10-01` to the path that sends `billing_policy` and can leave the preview calls as they are. If another feature later starts sending `billing_policy`, that request needs the header too.